# How to configure auto mode and MCP tasks in Claude Code behind an LLM gateway

Claude Code's auto mode can check tool calls in two places: a server-side check or a built-in classifier. Version 2.1.319 (November 6, 2026) changed how the two relate when telemetry or feature flags are off, a condition that includes LLM gateway setups.

**1. Confirm your version.** Run `claude --version`.

**2. Know the new default.** With telemetry or feature flags off, that release stopped falling back to the built-in classifier. A call the server couldn't check was asked about or denied. Bedrock, Vertex and Foundry kept their earlier behavior.

**3. Pick a checker.** To stay on the built-in classifier:

```bash
export CLAUDE_CODE_AUTO_MODE_SERVER=0
```

To turn on the server-side check behind an LLM gateway:

```bash
export CLAUDE_CODE_AUTO_MODE_SERVER=1
```

The value `1` took effect from 2.1.319 even with `CLAUDE_CODE_DISABLE_EXPERIMENTAL_BETAS` set. One exception matters to administrators: when managed settings set `CLAUDE_CODE_DISABLE_EXPERIMENTAL_BETAS`, those managed settings have to set the `1` as well.

**4. Switch it off outside the project if you want it to stay off.** After the same release, neither a project's settings files nor a plugin could re-enable the server-side check once you had disabled it outside the project.

**5. Decide about MCP tasks.** An MCP task is a tool call that an MCP server runs as a task; in the terminal, Claude Code moves it to the background and tells Claude the result when it finishes. Version 2.1.319 made these work in the terminal without feature-flag fetching, which covers LLM gateways, Bedrock, Vertex, Foundry and `DISABLE_TELEMETRY`. To turn them off:

```bash
export CLAUDE_CODE_DISABLE_MCP_TASKS=1
```